A researcher building a lab-instrument automation tool has Anthropic's demo desktop container running and open in her browser. She wants to try the version in which `screenshot`, `left_click`, `type`, and `zoom` arrive as separately named calls, and she assumes she must edit the demo's code.

The choice is made in the web interface. The computer use reference implementation (`computer-use-demo` in the `anthropics/claude-quickstarts` GitHub repository) can use `computer_toolset_20260801`, the computer use toolset that gives Claude 17 member tools. Two steps enable it. First, choose a model that supports the toolset, such as Claude Opus 5.6 (`claude-opus-5-6`). Second, select the toolset under **Tool Versions** in the web interface's sidebar.

Model choice matters, because Claude Opus 4.7, Claude Opus 4.6, Claude Sonnet 4.6, and Claude Opus 4.5 support computer use only through the `computer_20251124` tool version, which requires a beta header.